**Q: I assume Zoom tells me when an RTMS stream is over with a "stopped" event that mirrors the "started" one, and then I tear things down. Correct?**

That's correct. RTMS is Zoom's media streaming over WebSockets, and in the lifecycle that the Zoom plugin for Claude describes, the stream ends with a `.rtms_stopped` event for the meeting, webinar or session. It is the counterpart of `meeting.rtms_started`, `webinar.rtms_started` and `session.rtms_started`, the events that begin the flow. After the stopped event, your app closes its sockets and cleans up. An RTMS client opens two WebSockets during setup, one for signaling and one for media. This is the final stage of the lifecycle.